**Concrete reporting thresholds for single-pass review on Claude Sonnet 5**

A reporting threshold is the line between findings that a code reviewer reports and those it omits. When Claude Sonnet 5 is meant to filter its own findings in a single pass, the prompt should define that line concretely instead of using qualitative terms such as "important." An example of concrete wording:

```text
report any bugs that could cause incorrect behavior, a test failure, or a misleading result; only omit nits like pure style or naming preferences.
```